"When can we call it done?" asks the owner of a real-estate listing assistant on Claude Mythos 5.1. Its developer has stopped re-rendering the system prompt on every turn, and "fewer problems" is not an answer the owner accepts.

Claude Mythos 5.1 has preserved thinking, which checks each replayed `thinking` block against the conversation that produced it. The three-arm protocol, used when a project has an eval, gives a finish line for Arm 3, the fixed harness run with `drop_block` set.

The target has two parts. First, the test slice shows no `prefix_binding_mismatch` entries; entries from the separate model check are counted apart. Second, the eval score is within noise of Arm 1, the existing baseline. The zero means something only if the slice replays thinking on most turns and was captured on the target model, so the developer verifies both before reporting.